# Worked example: a Windows rollout of Claude Desktop on 3P with a Mantle helper script

Dana administers Windows laptops and is connecting Claude Desktop on 3P (third-party inference) to Amazon Bedrock Mantle. She has chosen a credential helper, the option for deployments where the token must not be stored statically. The helper is an executable that prints the bearer token to stdout at runtime, and its key is `inferenceCredentialHelper`.

On an evaluation laptop she selects **Developer > Configure Third-Party Inference…**, finds the **Connection** section and picks **Bedrock Mantle** as the **Inference provider**. The credentials card comes next.

- **Credential kind:** She selects **Helper script**. The other option is **Static API key**.
- **AWS region:** She types `us-east-1`.
- **AWS bearer token:** She enters no token, because this field takes the Mantle bearer token when the kind is **Static API key**.
- **Bedrock base URL:** She leaves this optional field blank, so the default `bedrock-mantle.<region>.api.aws/anthropic` endpoint stays in place.

Had Dana filled in the base URL, her entry would have replaced that default, and it would have needed the full SDK base URL including the `/anthropic` path:

```text
https://bedrock-mantle.us-east-1.api.aws/anthropic
```

Under **Models** she adds one **Model list** entry, the minimum. Clicking **Export** produces a `.reg` file for Windows, which she deploys with her mobile device management (MDM) tool. A macOS fleet would receive a `.mobileconfig` file instead.